**`api_error` event in Cowork's OpenTelemetry export**

`api_error` is logged when an API request from Cowork to Claude fails. In addition to the standard attributes, such as `session.id`, the event has `event.timestamp` (ISO 8601), `event.sequence` (a counter for ordering events with the same timestamp), `model`, `error` (the error message), `status_code`, `duration_ms` (request duration in milliseconds), `attempt` (the attempt number for retried requests), and `speed` (`"fast"` or `"normal"`). Monitoring is a Team and Enterprise plan feature. For sessions running on a user's computer, it requires Claude desktop app version 1.1.4173 or later.